The console on a self-hosted Claude Managed Agents server is a webpage that the server delivers at the same address as its API. From a browser, a signed-in person can create agents and run sessions there. The same page manages environments, credential vaults, memory stores, and skills. None of this work needs an SDK or a CLI.